An outdated price on a purchase order causes trouble when it is passed off as current, because that invites a later argument over the variance between the order and the bill. Age alone is not the problem, and even a four-month-old figure is usable. Claude therefore quotes the last known price per item together with when it is from, and enters nothing where no price is known so the vendor can supply it. These pricing instructions belong to the inventory-planner skill of Anthropic's Small Business plugin.